Seven days is the span of the "recent" files in one Claude Code memory system, and anything older belongs in "archive" files. A consolidation step that runs daily sorts everything into those two tiers, while a separate compression step runs hourly and merges entries written on the same day. This arrangement of hourly and daily passes belongs to the Remember plugin.